A ticketing site expects a busy sale and wants to raise how many Claude requests per minute its support workspace may send. The engineer worries about wiping the token caps, so his draft script reads all the caps and sends them all back.

The Rate Limits API, part of the Admin API, makes that unnecessary. A `POST` to `/v1/organizations/workspaces/{workspace_id}/rate_limits/{rate_limit_id}` takes a `limits` array of one or more `{type, value}` entries. Limiter types, the quantities being capped, keep their current values when the request doesn't name them. This body changes only the request rate:

```json
{
  "limits": [
    { "type": "requests_per_minute", "value": 2000 }
  ]
}
```

To change several caps together, add more entries, each for a different limiter type. Setting workspace limits isn't available on Claude Platform on AWS.